**Q: I'm brand new to `mcpdo`. Could you walk me through a normal session from start to finish?**

A session with `mcpdo`, the experimental MCP client in `@modelcontextprotocol/inspector`, goes from finding a server to connecting, working with it and closing it. Here `my-server` is an entry in the catalog, the file of servers you can connect to:

```bash
mcpdo servers/list                            # catalog entries you can connect
mcpdo connect my-server                       # connect a catalog entry
mcpdo @my-server tools/list
mcpdo @my-server tools/call echo message:=hi
mcpdo @my-server resources/read file:///tmp/notes.txt
mcpdo connections/list                        # what's open
mcpdo disconnect my-server
```

The `@my-server` prefix names the open connection, so listing tools, calling `echo` and reading the resource all reuse that one connection until you disconnect.